**`request_id` in Managed Agents error responses**

`request_id` is a top-level field in the JSON body of an error from a Claude Managed Agents endpoint (beta), next to `type` and `error`. A sample value is `req_011CRv1W3XQ8XpFikNYG7RnE`. With it, Anthropic can trace the request end-to-end, so include it whenever you report an issue to Anthropic.

```json
{
  "type": "error",
  "error": { "type": "api_error", "message": "..." },
  "request_id": "req_011CRv1W3XQ8XpFikNYG7RnE"
}
```